**Q: My understanding is that the summary at the top of a binder-gauntlet dossier is meant to be really short, under ten lines or so. Is that right, and what has to fit in it?**

That's right. The dossier template in Anthropic's binder-gauntlet skill sets the Summary, section 0, at 5–8 lines. Five things go into it. It says how many binder designs pass the consensus rule, which is a rule you stated in advance. It gives the scores of the controls. It reports how many candidates were set aside, along with the commonest reason. It names the two or three developability flags that recur across designs. Finally, it says what was not checked.